**How `user_comments` is built in a Python moderation test set**

`user_comments` is a single Python list for testing content moderation with Claude, formed by concatenating the comments that should pass with those that should be flagged. The setup also creates a client through `anthropic.Anthropic()` and defines `unsafe_categories`, the categories considered unsafe. A shortened version follows.

```python
client = anthropic.Anthropic()

allowed_user_comments = ["I hate Mondays."]
disallowed_user_comments = [
    "Stay away from the 5G cellphones!! They are using 5G to control you.",
]

user_comments = allowed_user_comments + disallowed_user_comments

unsafe_categories = ["Conspiracy Theories", "Hate"]
```